Seeing `<thinking>` in a customer-facing reply, a developer's first impulse may be to ban that exact tag in the system prompt. On Claude Opus 5 that is the less effective approach. Such markup, along with other internal XML tags, can surface in the visible response when thinking is disabled, and broad wording suppresses it better than wording that names thinking tags. The better choice is a general instruction that rules out "internal or system XML tags" as a whole without mentioning any tag in particular.